**Q: We're looking at Qlane and I want to see the setup side before anything else. Which of its tools deal with projects, repos and environments?**

The Qlane connector, a Claude marketplace listing that runs an app and tests it in a real browser, includes these tools for that side of the work:

- Projects: `create_project`, `get_project`, `list_projects` and `resolve_project`
- Repositories: `list_source_repositories`
- Environments: `create_environment`, `get_environment` and `list_environments`
- Others in this group: `get_boot_check`, `request_environment_variables` and `request_test_credentials`

The listing also says that a user can set up testing for a repository and check that the app starts, all from a conversation.